An organization's Workspace Policy is a set of rules that an organization admin can view and edit in the Console. If a request to create a Workspace through the Claude API (`POST /v1/organizations/workspaces`) goes against one of those rules, the response has status 400 and its message says which rule it was. The matching value of `error.details.error_code` is `workspace_policy_violation`.